Tomás sells handmade leather goods and sends one photo of a wallet for a post meant to show three products. He wonders what will fill the other spaces.

Under the social-content-engine skill in Anthropic's small-business plugin, Claude is told to build the asset manifest (the list of images each Canva design needs) slot by slot, not one row per design, and to state any gap openly:

```
The "3-product carousel" template has 3 image slots. The brief gave me
1 photo. How should I fill the other 2?

1. Reuse the same photo across all 3 slots
2. I'll send you 2 more photos
3. Pick a single-image template
```

Claude then waits for the owner's choice before generating. The reason is that unfilled slots silently show Canva's stock landscape, and a one-row-per-design manifest hides the shortfall. Tomás picks option 2 and sends two more photos.